**Network controls for the browser use tool**

The browser use tool (`browser_toolset_20260801`) drives a browser hosted in your own environment, so the sites Claude visits see the network identity of your executor, the component that runs Claude's calls. Limit what that browser can contact with a domain allowlist, a list of permitted hosts, and enforce it at the network layer. Loopback, link-local, and private address ranges should be blocked too, with an exception only when the task needs them.